**Latest version per Claude family, with API strings?**

Going by version number among the current Claude API models:

| Family | Highest-numbered model | Alias |
|---|---|---|
| Fable | Claude Fable 5.2 | `claude-fable-5-2` |
| Mythos | Claude Mythos 5.2 | `claude-mythos-5-2` |
| Opus | Claude Opus 5.6 | `claude-opus-5-6` |
| Sonnet | Claude Sonnet 5.6 | `claude-sonnet-5-6` |
| Haiku | Claude Haiku 5.5 | `claude-haiku-5-5` |

Claude Mythos 5.2 is open to verified organizations only; the other four are Active without that condition. The top numbers differ by family: Fable and Mythos stop at 5.2, Opus and Sonnet reach 5.6, and Haiku reaches 5.5. Use these exact aliases rather than carrying one family's number over to another, because incorrect IDs cause API errors.